Files that Claude opens or edits while driving a desktop stay on the developer's side, along with the screen captures, mouse movements and typed keys of the session. Anthropic does not store them. What reaches Anthropic is the content of each API request, namely the screenshot images and action requests, which it processes in real time and retains according to the API and data retention policy. This split follows from the design of Claude's computer use tool: it is a client-side tool, run in the developer's own environment.